**Q: Our export came in late, after the pulse had already run. I believe I can simply run it again without creating duplicates?**

You can. Re-running morning-plant-pulse, from the Claude for Manufacturing plugin, for a day already reported overwrites that day's record and updates the same dashboard. It never creates a second record or a second page. When a late export lands, the re-run replaces the day's `data_complete: false` record with the complete one. Renaming is a separate case. If someone renamed the Operations Command Center dashboard, the lookup by title cannot find it, so a new dashboard is created and the run says so.